Cache re-write costs were within $0.01 USD of each other for two arms of Anthropic's August 24, 2026 triage-agent test on Claude Sonnet 5. One arm changed nothing ($0.81 USD per session). The other switched effort and added a tool on the first request after the first compaction, which summarizes the conversation ($0.75 USD). The second arm's lower total does not come from caching. It reflects the low-effort requests that arm made before the change, and the second compactions that two no-change sessions ran near the end.